The Computer access setting can't be turned on in a Claude Enterprise organization with customer-managed encryption keys (CMEK). Its job is to let Claude use a member's computer in cloud runs of scheduled tasks and in chats on the web or in the mobile apps. Chats in Claude Desktop on that computer aren't governed by it. Browser use belongs to Claude in Chrome, whose setting is reached from the Claude in Chrome item under **Organization settings** in claude.ai.